**`classifier_category` on tool decision events**

`classifier_category` is an attribute of Claude Code's `claude_code.tool_decision` OpenTelemetry event. It holds the name of the policy or built-in rule that the auto mode classifier named when it blocked a tool call, written in lowercase with underscores. The Data Exfiltration rule, for example, appears as `"data_exfiltration"`. It requires Claude Code v2.1.301 or later and this variable:

```bash
export OTEL_LOG_TOOL_DETAILS=1
```

Two more conditions must both hold: `classifier_verdict` is `"block"`, and the classifier gave exactly one name that Claude Code recognizes as a policy or a built-in rule.